**Q: Claude admin here. I want only admins sending invitations. Is that the default, or do I need to change something?**

That depends on your plan. The feature to look at is member-to-member invites, which lets non-admin members invite teammates by email.

On Claude Team plans, new organizations have it enabled by default, so you need to turn it off. On Claude Enterprise plans it is disabled by default, so unless an admin has enabled it, you already have what you want.

Admins can switch it either way in the admin settings. While it is disabled, admins are the only people who can send invitations.